Sofia, a data engineer at a recipe app, is planning the tables that will store trace data from the Claude API. Before she designs them, she has to know which setting decides what each exported record holds.

In the Claude API's beta Telemetry Destinations, that setting is the content mode. A telemetry destination is an OpenTelemetry destination registered for an organization, and its content mode determines what the spans that the API exports to it contain. The type has two possible values:

```
BetaTelemetryDestinationContentMode = "metadata_only" or "content"
```

A destination's mode is therefore either `"metadata_only"` or `"content"`. To learn what the spans contain in each mode, Sofia turns to the OpenTelemetry export guide, which the API reference names for that detail.